**Floot: building and hosting apps from Claude**

Floot is a plugin listed in the Claude marketplace. Its purpose is building and hosting websites and mobile apps, and the work is done with the user's own Claude subscription. The plugin works in three places: Claude, Claude Code and Cowork.

The process that Floot's listing describes starts with a description from the user. The user says what app they want, and Claude writes the code in a Floot project. Claude then puts the result online as a web app with an address of its own.

The web is one destination, and mobile is another. According to the listing, the app can also be shipped as an iOS and Android app, going to the App Store and Google Play.

Floot says that five services come with every project:

1. a database
2. user sign-in
3. file storage
4. email
5. push notifications

Because these are part of each project, the listing says, the user doesn't need to set up any servers.

The arrangement divides the work among three parties. The user describes the app, Claude writes its code, and the Floot project holds that code and comes with the services listed above. Floot summarizes the offer in one line: "Build and host websites and mobile apps using your own Claude subscription."